The crm-autopilot skill in Anthropic's small-business plugin says that weekly or twice-weekly standing runs (scheduled sweeps of the CRM) fit most businesses, matched to how often the owner actually talks to customers. Daily is usually too often, because there isn't enough new activity and the report becomes noise. Claude is told to ask about cadence once at setup and then leave it alone:

```
Weekly on Monday, or twice a week? Weekly works for most people — daily
ends up being a lot of empty reports.
```